"Who agreed to live with that gap, and how long does the agreement last?" The developer at a karaoke-app company couldn't say. Her script reads only today's verdict for each Claude security item, with no names or dates.

Security posture data in the Compliance API comes from two places. The events in the Activity Feed tell who accepted which risk, when, and until when; reading them takes `read:compliance_activities` or `read:org_audit`. The endpoint returns current results for one organization per call, with no history, and takes `read:compliance_org_data` or `read:org_audit`. Current results are where to look for risks in effect, and they also suit dashboards and checking stored events. For the name and dates, she collects feed events. When comparing the two, she allows for differences, since the endpoint's response omits some controls and some attestations.